**Questions and answers: Microsoft Clarity Skills - Automations.app**

*What kind of product is Microsoft Clarity Skills - Automations.app?*
It is a plugin listed in the Claude marketplace. It packages 14 Microsoft Clarity Agent Skills, described in the listing as practical, for analyzing website behavior with Clarity data.

*Who makes it, and where is it filed?*
The maker is Automations.app. The plugin appears under the Product category and the Websites category.

*What does the Verified label on the listing mean?*
Verified is the plugin's developer tier. The Claude marketplace defines it this way: "Verified plugins come from developers whose identity Anthropic has verified." The definition refers to the identity of the developer.

*Can the plugin help plan a test of a page change?*
Yes, through the skill `clarity-experiment-design`. As the listing describes it, this skill designs a controlled UX (user experience) experiment from Clarity aggregate observations. The design spells out three elements explicitly: the outcomes, the sample assumptions and the guardrails.

*Does that skill start from individual records or from aggregates?*
Its stated starting point is aggregate observations from Clarity. The description reads, "Design a controlled UX experiment from Clarity aggregate observations with explicit outcomes, sample assumptions and guardrails."